A public observatory's PHP tool logs when each uploaded document will lapse. The line works for tonight's sky chart notes, which have a time limit, and breaks on the telescope handbook, which has none, because there is no date to format.

In the Claude Files API, a file's `expiresAt` property holds its expiry time. When the Anthropic PHP SDK's `$client->files` is used with no beta header (SDK 0.43.0 or later), `expiresAt` is `null` for a file uploaded without an expiry. PHP's null-safe operator `?->` covers both cases:

```php
use Anthropic\Core\FileParam;

$handbook = $client->files->upload(
    file: FileParam::fromResource(fopen('handbook.txt', 'r'), contentType: 'text/plain'),
);
echo $handbook->expiresAt?->format(DATE_ATOM), "\n";
```

For the handbook this prints only a newline; for a file with an expiry it prints the date.